Priya has just joined a small analytics company as a backend developer. Her first ticket asks her to add a line to the service's startup log that shows which Anthropic organization the service is running under, so that the on-call engineer can see it at a glance. She has the service's API key and nothing else.

The Claude API has an endpoint for this job, called Get Current Organization. It is a `GET` request to `/v1/organizations/me`, and it retrieves information about the organization associated with the authenticated API key. The endpoint is listed in the beta part of the Claude API reference.

Priya adds a startup step that sends `GET /v1/organizations/me` using the service's own key. The reply describes the organization tied to that key, and she writes the organization's name from that reply into the log.